Once the SDK package for Claude Models on Google Cloud (Google managed) is installed, code leaving Claude Models on Google Cloud (Anthropic managed) gets a different client. Rust drops `google_cloud::Client` for `vertex::Client`, and Ruby drops `Anthropic::GoogleCloudClient` for `Anthropic::VertexClient`. PHP code that used `Anthropic\GoogleCloud\Client` now uses `Anthropic\Vertex\Client`. In Java, `GoogleCloudBackend` gives way to `VertexBackend`. Go moves from `googlecloud.NewClient()` to `vertex.WithGoogleAuth()`, while C# trades `AnthropicGoogleCloudClient` for `AnthropicVertexClient`.